**Sent input at `requires_action`, hit an error, agent ignored the input. Lost?**

Unread, for now. This happens in a Claude Managed Agents (beta) session with async tools under three conditions: the thread was at `requires_action`, a call from one of the agent's scripts still waits on you, and an `exhausted` error from outside a model request came as the server started to run the thread again. An `exhausted` error is a `session.error` event whose `retry_status` has the type `exhausted`.

The message or answer that you sent then stays unread until the thread gets its next input. Meanwhile the thread goes idle with `requires_action` again, and its scripts stay open.